**Controls against untrusted input in Claude Managed Agents**

Smallest tool set, separation of untrusted input from powerful tools, and approvals for risky actions are the three controls that Claude Managed Agents (beta) pairs with the risk of untrusted input steering an agent. An example of that risk is a ticket whose text tells the agent to cancel every open order. The first control keeps the agent's tools to a minimum, the second keeps text like that ticket away from powerful tools, and the third requires approval for a risky action.